**The role setting for adding or removing Claude Tag channel managers**

Adding or removing channel managers, the organization members named to set up specific channels, is open to a Claude Tag admin whose custom role carries a second setting. The first requirement is the **Claude Tag Admin** permission, offered on the Enterprise plan. The setting that completes it in the same role is **Identity & Access** with the value **Can manage**.